**My designer sent a large print JPEG and a big animated WebP, and Claude Code refuses both. Aren't JPEG and WebP fine?**

These two variants are special cases. Claude Code can't decode a CMYK JPEG, so when one is over the pixel limit (for example `2000x2000px`), it can't be sent and you get `Unable to resize image`. Re-save that file as an RGB PNG or JPEG and try again.

The animated WebP fails in a similar way when it is over the pixel limit and Claude Code cannot decode its first frame. Save the first frame as a PNG or JPEG and attach that instead. The error message names the cause in both cases, so you can tell which one you hit.